A grants administrator at a university is closing out an award that paid for a device trial. The lab asks him when the clock on keeping the paperwork starts and how long it runs.

The clinical trial protocol template in Anthropic's clinical-trial-protocol skill (FDA-Clinical-Protocol-Template.md in the anthropics/healthcare repository) gives the National Institutes of Health figure in section 10.1.9.2, "Study Records Retention." For NIH, grantees must retain records for a period of three years from the date of Federal Financial Report (FFR) submission. The three years are therefore counted from the day the FFR is submitted. The same passage says the investigator should follow whichever retention rule has the longest period, so the administrator tells the lab that three years from FFR submission is the NIH requirement and that a longer rule, where one applies to the study, should be followed.